**Q: What does the "finalize" step of the Clinical Trial Forecast skill actually ask Claude to do?**

The prompt at `clinical-trial-forecast/prompts/sim_finalize.md`, in the anthropics/life-sciences GitHub repository, casts Claude as a quantitative scientist. By this point a Monte Carlo simulation of the trial has already been accepted. Claude's job is to produce the publication-grade description of that simulation for the report to present. The description covers four things: every stage of the architecture with its mathematics, every parameter with the evidence that anchors it, the standard forecast figures, and the summary statistics. The prompt tells Claude to model these deliverables on a professional trial-forecast report.